**Questions and Answers: Accounts, Files and Tools in CiteLLM**

*What is CiteLLM?*
It is a connector for Claude that provides citations for answers taken from PDFs.

*How does a user sign in?*
Sign-in to CiteLLM is done with Google.

*What does CiteLLM say happens to a user's PDFs?*
The listing makes this statement: "your PDFs are private and temporary by default, and never used for training." The phrase "by default" qualifies the privacy and the temporary status of the files.

*How many tools does the connector give Claude?*
There are 15, and each name starts with `citellm_`.

*Which tools deal with the PDFs themselves?*
Seven tools, judging by their names, cover handling and reading files. Two refer to uploading: `citellm_open_pdf_upload` and `citellm_prepare_pdf_upload`. Reading and searching appear in `citellm_read_pdf`, `citellm_read_pdf_pages` and `citellm_search_pdf`. The remaining two are `citellm_refresh_pdf_access` and `citellm_delete_pdf`.

*Which tools relate to evidence and exports?*
Two carry "evidence" in their names, `citellm_review_evidence` and `citellm_validate_evidence`. Three carry "export": `citellm_export_pdf`, `citellm_export_report` and `citellm_export_xlsx`.

*What else is in the set?*
The last three tools are `citellm_list_templates`, `citellm_save_template` and `citellm_usage`.

*Does CiteLLM show how a computed number was reached?*
According to its listing, calculated figures show their formula, with each input highlighted.